**A sandbox flag that reads `off`**

Reviewing traces from Claude for Word, a new monitoring analyst notices a sandbox field that is `on` for some turns, `off` for others, and missing on a few. He starts drafting a ticket for every `off`.

The field is `sandbox.function_freeze` on `agent.query`, the root span that Claude for M365 sends to a custom OpenTelemetry collector for each user turn. It shows whether an extra protection for the scripts Claude runs was active in that task pane. A value of `off` needs no action, so the tickets are unnecessary. A missing value is expected as well, because the attribute is not set until the task pane has run its first script.

Claude Enterprise organizations and direct-provider deployments on Amazon Bedrock, Google Cloud Vertex AI, Microsoft Foundry, or an LLM gateway can use a custom collector.